Did you bring your own certificate authority (CA) or server certificate to a Helm install of the MCP tunnel stack for Claude Enterprise? Those live in the Kubernetes Secrets `tunnel-ca` and `tunnel-tls`. The CA and server certificate that setup stores are in `mcp-tunnel`. The connect token is in `tunnel-connect`, and the setup token is in `tunnel-setup`. Don't assume these names still match after you have replaced a connect token or your own CA; `kubectl -n mcp-tunnel get secrets` shows the current ones.